**Troubleshooting: Claude API requests to Opus models that now return errors**

*Every call to `claude-opus-4-1-20250805` fails.* Claude Opus 4.1 was retired on August 5, 2026, and since then all Claude API requests to it return an error. Change the model; the recommended replacement is Claude Opus 5 (`claude-opus-5`). Researchers who still need Claude Opus 4.1 can ask for ongoing access through the External Researcher Access Program.

*Calls to `claude-opus-4-7` fail when they include `speed: "fast"`.* That parameter requests fast mode, which was removed for Claude Opus 4.7 on July 24, 2026. Claude Opus 4.6 falls back to standard speed in this situation, but Claude Opus 4.7 does not and returns an error. The removal left Claude Opus 4.7 available at standard speed, so one fix is to drop `speed: "fast"`. If you need fast mode, migrate to Claude Opus 5 or Claude Opus 4.8.

*A 400 error appears after switching from Claude Opus 4.8 to Claude Opus 5.* Look for `thinking: {"type": "disabled"}` in the request, then check the effort level. Claude Opus 5 rejects disabled thinking at effort `xhigh` or `max`, which is a breaking change from Claude Opus 4.8. Either remove the `thinking` override or set effort to `high` or below.

*You cannot tell which workspace a credential is using.* Read the `anthropic-workspace-id` response header, which the Claude API added on August 11, 2026. Its value is the ID, prefixed `wrkspc_`, of the workspace that the request's API key or access token resolved to. The organization's default workspace is reported through this header too.